**When is it safe to clean up, and when do I stop reading?**

*Experienced with streaming APIs, new to Claude Managed Agents. I see no stop event for a previewed message. What signals cleanup, and what ends my Python session loop?*

Event deltas (beta) have no stop event for the previewed event. Normally the buffered `agent.message` closes its preview. After that, `span.model_request_end` means no more deltas are coming, so close any preview whose buffered event never arrived. That can happen when a turn errors or is interrupted, and the span event still arrives. On the session-level stream, exit on `session.status_idle`:

```python
case "span.model_request_end":
    previews.clear()
case "session.status_idle":
    break
```

`previews` is your dictionary of unreconciled snapshots, keyed by event ID. Don't break on the span event, which marks the end of one model request.